A fund close to the end of its investment period may be more motivated to make an acquisition. For that reason, fund vintage and deployment pace are worth checking when financial sponsors are assessed as potential buyers in a sell-side M&A process. This advice is one of the important notes in buyer-list, a skill that Anthropic includes in the Investment Banking plugin of its GitHub repository anthropics/financial-services.